**Q: Can a customer who hasn't been approved for EFS still send requests through our EFS project and just skip the safeguards?**

Not on the models that Enterprise Frontier Safeguards (EFS, in beta) covers. On Claude Models on Google Cloud (Google managed), a platform's EFS project refuses any request to those models that lacks an active user profile, the per-customer record whose ID travels in the `anthropic-user-profile-id` header. Reserve that project for end customers with EFS. End customers without EFS go through a different Google Cloud project, and so does your own company's traffic. On this platform, the Google Cloud project is the boundary between EFS traffic and other traffic.